Checking a loan, an amount due or an EMI Network Card does not have to involve the Bajaj Finance app or website. A customer can put the question to Claude in ordinary words instead, provided Claude has been connected to their account. The marketplace listing that makes this connection is the Bajaj Finance connector for Claude, summarized there as "View your Bajaj Finance loan status, upcoming EMIs, and EMI Card limit." An EMI is an equated monthly instalment.